**Auto mode and `dontAsk` improvements in Claude Code 2.1.348**

Claude Code 2.1.348 improved the prompt that appears after auto mode blocks a command. Commands containing pipes or `&&` can now be allowed for the session, where before they could be allowed just once. The release also changed `claude -p` and `dontAsk` mode: when a permission rule allows a program but not through `xargs`, Claude now runs the program directly instead of giving up.